A fallback credit token is the value that a Claude refusal can carry so that a retry on another model is billed at cache read prices. On Amazon Bedrock (including bedrock-runtime) and on Claude Models on Google Cloud (Google managed), this token is bound to your caller identity. The reason is that these platforms have no workspaces. Fallback credit is in beta on both, with the header `fallback-credit-2026-07-01`.